Staging is built into the measured search, the method for comparing many latency changes to a Claude API workload on an eval. A lever is one kind of change that can affect latency, such as caching, the model or the effort level. Crossing every lever fully with every other lever is unaffordable on any real eval, so the search moves through a fixed order of stages instead. That order is followed per workload: a project with two workloads runs the stages for each one.